`annotations` is an optional property of content items in Model Context Protocol (MCP) tool results, as defined in specification version 2026-07-28. It supplies metadata about the item's audience, its priority and its modification time. All five content types accept it: text, image, audio, resource links and embedded resources. The format matches the annotation format of MCP resources and prompts.

```json
"annotations": {
  "audience": ["user", "assistant"],
  "priority": 0.7,
  "lastModified": "2025-05-03T14:30:00Z"
}
```